**Does Claude Code send my gateway the same request it sends to Anthropic?**

*Q: I run the LLM gateway for our team. If I point Claude Code at it, do I get a trimmed-down request?*

Almost nothing is trimmed. A gateway configured through `ANTHROPIC_BASE_URL` is, from Claude Code's point of view, an Anthropic-format endpoint. It receives the beta headers and request body fields that `api.anthropic.com` would receive. The one difference is a small group of diagnostics and defaults that Claude Code keeps for direct connections to Anthropic; the fine-grained tool streaming default is an example. Membership of that group shifts between Claude Code releases, so avoid writing gateway logic that assumes a particular item is in it or out of it.